**`app.getHostCapabilities()?.sandbox?.permissions`**

This expression tells an MCP App view which device features Claude granted it. A view is one rendered instance of the app's UI in Claude. Read the value in the view's script after `app.connect()` resolves, and treat each key as a granted feature:

```js
await app.connect();
const granted = app.getHostCapabilities()?.sandbox?.permissions;
```

Claude on mobile doesn't report these features. The check matters for apps that embed websites, since a view can't use the camera, microphone, location or clipboard write when Claude allows an origin for it.